**Total beginner question: when I use Anthropic's built-in programmatic tool calling, who takes care of what?**

Anthropic covers container management, code execution, and secure tool call communication. The built-in feature is a managed version of sandboxed execution, with an opinionated Python environment and instructions tuned for Claude, and it is safe and secure by default. You enable it with a tool definition and run no execution infrastructure; your app still answers calls to your own tools.

Pick it when you're on a supported platform and model and don't need your own execution environment. It requires the code execution tool at `code_execution_20260120` or later. Claude Opus 5.6 and Claude Haiku 5.5 support it, while Claude Haiku 4.5 accepts that tool version but doesn't support programmatic tool calling.